Mei is building a plant-identification tool for Claude in which a gardener points a phone at a leaf and takes a photo from inside the tool's panel. During her trial run in Claude, the photo step can't reach the camera, and she starts rewriting code that she suspects is broken.

The cause may be the way she is testing. Mei added her MCP (Model Context Protocol) server to Claude as a custom connector, that is, by its URL rather than from a listing in the Connectors directory. While a server is tested as a custom connector, its views can lose some device features, and the camera is one example. Developers should plan for that loss during testing. Mei can schedule her trial around it and spend the session on the parts of her connector that don't depend on the camera, such as its tools and their results.